**Q: Checklist, please: how should an Admin API key be handled when a service uses it to fetch Claude token and cost reports?**

Three practices apply when a service calls the Usage and Cost Analytics API (beta) with an Admin API key:

1. Give the service that collects the data a key of its own.
2. Keep that key in a secrets manager.
3. Rotate it regularly.

For a Console Admin API key, the third item can be enforced: set a key expiration at the time you create the key. A Claude Console organization also has an alternative without a long-lived key, which is a Workload Identity Federation rule with the `org:admin` scope that gives the service short-lived tokens.